**Claude and other providers in the same dashboards**

Teams that use Claude together with other providers can view trace data from all of them in the same tools and dashboards. Anthropic attributes this to the format of the traces that the Claude Platform sends: they follow the OpenTelemetry GenAI semantic conventions. The company stated this on October 14, 2026, in its announcement of OpenTelemetry traces for Managed Agents, the Messages API, and its SDKs.